The exception to stream resumption in the Claude Messages API covers structured outputs and strict tools. Ordinarily an interrupted stream can be continued by saving the partial response and sending a continuation request. When the stream uses either of those two features, skip that approach. Do not continue from the partial output; discard it and send the request again.